After a surprising bill, the owner of an event-ticketing site asks for spending ceilings on all of the agent jobs already in progress. They were launched without any, and the developer's attempt to attach one afterward isn't accepted.

Claude Managed Agents (beta) doesn't allow it. A session update accepts a non-null `budget` only when the session currently has a budget. A session created without one can never gain one, and a session whose budget was removed with `"budget": null` can't get it back.

The fix belongs in the code that creates sessions: set a budget there on every job that might ever need a ceiling. The cap can be adjusted later by sending a new `max_list_cost`, in cents ("500" is $5), either higher or lower, provided it is strictly greater than the list cost the session has consumed.